**Three of us are putting together a planning doc in Claude. Can we all work on the same one instead of passing copies around?**

You can. Claude Artifacts lets a team work on the same doc, deck, design, or dashboard together, with Claude taking part as well. An artifact is the thing Claude has made, and collaboration on it happens through a shared link. That link is private by default, and the artifact is seen only by you until you share it. Once you share the link with your two colleagues, all three of you and Claude are working on one document.